**Q: Checking something about Claude Code permissions: a rule for Python commands should still match when I redirect the output to a file, shouldn't it?**

It should, as of Claude Code 1.0.123. That release made Bash permission rules support output redirections when matching. The changelog's example is this rule:

```
Bash(python:*)
```

It matches this command:

```bash
python script.py > output.txt
```

Version 1.0.123 brought two other changes worth knowing. It added the SlashCommand tool, which enables Claude to invoke your slash commands. It also migrated `--debug` logging to a file, so the logs are easy to tail and filter.